For an organization that runs an LLM gateway and wants developers to sign in to it using their company accounts, Claude Code offers the `inferenceIdpOidc` setting. Individual developers cannot enable this from a user, project, or local settings file, since the key is confined to managed settings, which are the settings an organization deploys.